**Generating, listing and getting Retool apps from Claude**

Generating a React app, listing apps and getting an app are the three app operations that have a named tool when Claude is connected to a Retool workspace. The matching names are `retool_generate_react_app` for generation, `retool_list_apps` for the listing and `retool_get_app` for a single app. These three are the app tools of the Retool plugin, which appears in the Claude marketplace.